**Q: Sketch wanted: a Claude Managed Agents "engineering lead" in Python that routes reviews to one agent, tests to another, and fans out on big changes.**

Assuming `reviewer` and `test_writer` are saved agents (beta API):

```python
orchestrator = client.beta.agents.create(
    name="Engineering lead",
    model="claude-opus-5-6",
    system="You coordinate engineering work. Delegate code review to the reviewer and test writing to the test agent. For a change across many files, start a workflow run that reviews them in parallel.",
    tools=[{"type": "agent_toolset_20260401",
            "default_config": {"permission_policy": {"type": "auto"}},
            "configs": [{"name": n, "enabled": False} for n in ("web_fetch", "web_search")]}],
    multiagent={
        "type": "multiagent_20261001",
        "subagents": {
            "type": "enabled",
            "predefined_agents": [
                reviewer.id,
                {"type": "agent", "id": test_writer.id, "version": 4},
                {"type": "self"},
            ],
            "inline_agents": {"type": "disabled"},
        },
        "workflows": {"type": "enabled", "predefined_agents": [reviewer.id],
                      "inline_agents": {"type": "disabled"}},
    },
)
```

The `system` prompt does the routing. The roster lists the latest reviewer, version 4 of the test agent, and copies of the lead. Disabling `inline_agents` twice stops the lead from using self-defined agents, and dynamic workflow runs use the reviewer. Give its sessions a budget. Amazon Bedrock accepts only the `coordinator` type.